While reading through setup instructions, a master's student keeps running into odd labels with two squiggly marks in front, and she wonders whether something failed to load.

Nothing is broken. The `start` skill of the bio-research plugin, in Anthropic's anthropics/knowledge-work-plugins repository, refers to most tools by placeholders that begin with `~~`. Examples include `~~literature database` for biomedical literature search and `~~chemical database` for the bioactive compound database. Not every tool gets this treatment; ClinicalTrials.gov, for instance, is named directly.

The skill opens with a note for this confusion: "If you see unfamiliar placeholders or need to check which tools are connected, see [CONNECTORS.md]." The student should open CONNECTORS.md, which is where the skill sends users both for unfamiliar placeholders and for checking which tools are connected.